**Q: Which files define the tools and their payloads in the commerce-agents shopping agent core?**

Three modules of the `shopping_agent` package in Anthropic's anthropics/commerce-agents repository cover this:

- `tools/registry.py` holds the tool contracts, in a fixed order.
- `tools/presentation.py` holds the payload schemas for the built-in presentation tools.
- `serialization.py` holds the payloads that read tools return.

Start with the registry to see which tools the shopping agent has, then go to `tools/presentation.py` or `serialization.py` depending on whether the tool presents something or reads data. All three files are under `shopping-agent/core`. The handlers for the tools are elsewhere, in `executor.py`, which defines `ShoppingToolExecutor`.